Provisioned skills are skills that an owner of a Claude Team or Enterprise organization makes available to all users in the organization. Each one appears in a member's individual Skills list with a team indicator, and the member can toggle it on or off according to preference. Once skills are enabled at the organization level, members are not limited to provisioned ones: they can also toggle on example skills and upload their own personal skills.